Ines writes a daily-standup skill for a Cowork plugin that three departments will share. Engineering tracks tickets in Jira, design uses Linear and marketing uses Asana, so she cannot name one product. The create-cowork-plugin skill in Anthropic's knowledge-work-plugins repository has plugin files such as skills and agents reference tools generically, with `~~category` placeholders. A placeholder stands for whatever tool the user connects in that category, so `~~project tracker` might mean Asana, Linear or Jira. The skill's example reads:

```markdown
Check ~~project tracker for open tickets assigned to the user.
Post a summary to ~~chat in the team channel.
```

During customization with the cowork-plugin-customizer skill, these placeholders get replaced with specific tool names. When engineering customizes her plugin, `~~project tracker` can become Jira.